Oluwaseun knows his company has about sixty team groups with their own Claude Code configuration, yet his script prints only twenty of them. He wants all sixty in one response.

The script calls `GET /v1/organizations/claude_code/managed_settings/rbac_groups`, which lists RBAC (role-based access control) Groups with managed settings. It is part of the Claude Code Managed Settings API, in beta for Claude Enterprise organizations only. Page size is set by the optional `limit` query parameter, which defaults to `20` and accepts values from `1` to `100`. Asking for the maximum covers his sixty groups:

```bash
curl "https://api.anthropic.com/v1/organizations/claude_code/managed_settings/rbac_groups?limit=100" \
    -H 'anthropic-version: 2026-10-21' \
    -H 'anthropic-beta: ce-claude-code-managed-settings-2026-10-06' \
    -H "Authorization: Bearer $ANTHROPIC_API_KEY"
```

The variable must hold an organization-level Admin API key with the `read:claude_code_managed_settings` scope. Beyond 100 groups, he would continue by passing the response's `next_page` token as `page`.